Before Claude is used on an important pull request, a trial in a separate branch is advised; before anything Claude wrote gets merged, a careful review of those changes is advised too. The first step concerns trying out the action, and the second concerns the code it produces. Both recommendations are stated in the Best Practices list of the FAQ for Claude Code Action, the GitHub Action in the anthropics/claude-code-action repository.